# Annotated schema: a veterinary visit record for claude-opus-5-6

Structured outputs, a Claude API feature, make Claude return JSON shaped by a JSON Schema that you supply. This schema turns a vet's dictated notes into a record using claude-opus-5-6.

```json
{
  "type": "object",
  "properties": {
    "visit_id": { "type": "string", "format": "uuid" },
    "visit_date": { "type": "string", "format": "date" },
    "species": { "type": "string", "enum": ["dog", "cat", "rabbit"] },
    "form_version": { "const": 2 },
    "weight_kg": { "type": "number" },
    "vaccinated": { "type": "boolean", "default": false },
    "medications": { "type": "array", "items": { "type": "string" } }
  },
  "required": ["visit_id", "visit_date", "species", "form_version"],
  "additionalProperties": false
}
```

**Types.** The record draws on five of the seven basic types: object, string, number, boolean and array. Integer and null are the other two. The `default` on `vaccinated` is legal, and it would be equally legal on any other supported type.

**Fixed values.** With `enum` on `species` and `const` on `form_version`, the output from claude-opus-5-6 matches the listed values exactly. Both keywords take strings, numbers, booleans or nulls only. An enum holding a complex type, such as an object describing a breed, gets a 400 error.

**Formats.** `uuid` and `date` come from a set of ten supported string formats. The other eight are `date-time`, `time`, `duration`, `email`, `hostname`, `uri`, `ipv4` and `ipv6`.

**Closing the object.** `required` names the mandatory keys. `additionalProperties` must be `false` on this object and on any nested object added later, because the Claude API answers any other value with a 400 error.

Claude 5.5 and earlier models differ in some rules and limits, so recheck the schema before using one of them.